**Q: I'm new to Confluence's API. I looked up an attachment and the download link came back with no hostname. What am I supposed to do with it, and how do I list or delete attachments?**

`GET /api/v2/attachments/{id}` returns the attachment's metadata, including `downloadLink` / `_links.download`. The confluence-api skill in Anthropic's claude-tag-plugins repository explains that these links are relative to the `/wiki` root, so you prepend `${CONFLUENCE_BASE}`, your site's `/wiki` address. The skill adds that the ad-hoc `/download/attachments/...` URLs are deprecated and prefers v1 `GET /rest/api/content/{id}/child/attachment/{attId}/download`.

For a list, `GET /api/v2/attachments` returns every attachment you can see, with params including `mediaType`, `filename` and `status`. `DELETE /api/v2/attachments/{id}` moves an attachment to trash and accepts a `purge` param.